**Why a tweet about cats triggered a calculator**

A tweet about owning four cats and adopting 2 more was meant to be scored for sentiment, yet Claude Haiku 5.5 treated it as an addition problem. The model requested the `calculator` tool with the input `{'num1': 4, 'num2': 2}` and left `print_sentiment_scores` unused. Two tools were on offer, the prompt deliberately gave no guidance about which to prefer, and the selection was left to the model. The Claude Cookbook notebook "Tool choice", published May 15, 2024, presents this as a risk of the Claude API's `tool_choice` value `{"type": "auto"}` without a good prompt.